**I'm new to AWS. In a daily GitHub Action where Claude debugs my production errors, where does it get the logs, and do I have to set anything up?**

The logs come from CloudWatch. In the log analysis step of this automated debugging workflow, the AWS CLI fetches CloudWatch logs from the last 24 hours, which matches an action that runs once every day. Claude then analyzes what was fetched. There is setup on your side: you need to configure appropriate AWS permissions for CloudWatch access so that the workflow is allowed to read those logs.